An operations engineer looks after a build server that a video team relies on. The team reports that their project refuses to configure because the server's build tool is out of date.

For Zoom Video SDK for Linux projects, the Zoom plugin's "Common Build Errors" guide covers the error "CMake version too old". Its fix is to install the latest CMake from Kitware's APT repository. The first command downloads Kitware's key, passes it through `gpg --dearmor` and writes it to `/etc/apt/trusted.gpg.d/kitware.gpg`. The second adds the repository, using the `focal main` line. The last two refresh the package lists and install CMake:

```bash
wget -O - https://apt.kitware.com/keys/kitware-archive-latest.asc | gpg --dearmor - | sudo tee /etc/apt/trusted.gpg.d/kitware.gpg
sudo apt-add-repository 'deb https://apt.kitware.com/ubuntu/ focal main'
sudo apt update
sudo apt install -y cmake
```

The Zoom plugin is a partner-built Claude plugin in Anthropic's knowledge-work-plugins repository.